**We just fixed our collector. I assumed a passing test in the Claude API would reset the destination's `delivery_health`, but it looks the same. Is that a bug?**

That's expected behavior. Calling the beta endpoint `POST /v1/organizations/telemetry_destinations/{destination_id}/test` leaves the telemetry destination as it was: its configuration, its `state` and its `delivery_health` all stay unchanged.

This holds in both directions. A passing test won't improve `delivery_health`, and a failing test won't make it worse or alter `state`. Treat the test as a one-off check whose answer you read from `result` in the response body, where the type is `success` or `failure`.